**I noted "two Mythos models" next to both Bedrock rows in my spreadsheet of Claude's classifier refusals. Can I merge the rows?**

Keep them apart, because the count matches but the versions don't. For classifier refusals in the Messages API, where a safety classifier declines a request and the response has `stop_reason` set to `refusal`, the pairs are:

| Platform | Claude Mythos models listed |
| --- | --- |
| Amazon Bedrock | Claude Mythos 5.1, Claude Mythos 5 |
| Amazon Bedrock (bedrock-runtime) | Claude Mythos 5.2, Claude Mythos 5.1 |

Claude Mythos 5.1 is the one version on both rows. Of these two platforms, only Amazon Bedrock lists Claude Mythos 5, and only bedrock-runtime lists Claude Mythos 5.2.